**Step-up authorization in MCP**

Step-up authorization is the procedure by which a Model Context Protocol (MCP) client obtains a new access token with an increased set of scopes. The MCP authorization specification (version 2026-07-28), which covers HTTP-based transports, says that clients receive scope-related errors at two points: during initial authorization, and at runtime as an `insufficient_scope` error. Clients SHOULD react to either kind by running a step-up flow to request the broader token, or by handling the error in some other appropriate way.